Good attorneys draft the same patent differently. Claim scope, drafting style, level of detail and how aggressively to distinguish the prior art are all choices on which two excellent attorneys can diverge, as Angel Wang explained in an Anthropic case study. So that a draft comes back reading like the work of a particular attorney or firm, Wang's company, Solve Intelligence, added templates, prompt libraries, project instructions and custom skills that Claude follows.